**The Cobrief plugin for Claude ships with a connector, right? Which host does it talk to?**

Yes, it does. On the Cobrief plugin's page in the Claude marketplace, the "What's included" list shows one item, which is labeled as a connector and shares the plugin's name, Cobrief. The host given for that connector is `mcp.cobrief.com`. Because the name appears twice, it helps to keep the two apart: Cobrief the plugin is the marketplace listing for searching European procurement data and managing a tender pipeline, while Cobrief the connector is the component inside it that connects to `mcp.cobrief.com`.